"Claude isn't available for your organization here" appears in the Claude for Microsoft 365 add-in when the member can't use add-in sign-in in the organization that they chose. The admin has three things to check in the Enterprise Admin Console: that the Connection page under Desktop 3P is saved, that "Allow sign-in from the Claude add-in" is on under Office Agents, and that the member is still in the organization. Sign-in from the add-in is off by default.